**`user.*` vs. `system.message` in Claude Managed Agents: when do I use which?**

Both are events that you send to the agent, one of the two directions in which events flow in Claude Managed Agents (beta). The other direction is the session sending events back to you.

The `user.*` family starts a session and steers it as it progresses. A `user.message` that says "Summarize the repo README" is a typical example. A `system.message` event has a different job: it appends system-level context. Choose a `user.*` event to get the agent going or to change its course, and choose `system.message` when what you're adding is context at the system level.